Running shell commands and fetching URLs are real capabilities, and in Claude Managed Agents (beta) the `bash` and `web_fetch` tools put them behind whatever instructions the agent follows. Consider a project that accepts pull requests from outsiders. One merged change could plant a new skill or edit an existing one, as could a compromised dependency or any person with commit access, and the next session that mounts the repository would load it with no review step. Before mounting such a GitHub repository, read through its `.claude/skills/` directory.